**Finding the PHP SDK version for a Claude Managed Agents capability**

A team that wants to host its own sandboxes for Claude Managed Agents gained Anthropic PHP SDK support, including sandbox helpers, on 2026-05-19 in version 0.23.0. Environment variable credentials and deployments arrived on 2026-06-09 in 0.29.0. Vault validation, webhooks, outcomes and multiagents date from 2026-05-06 and version 0.20.0. The earliest of these additions was Memory, which entered the SDK as a public beta on 2026-04-23 with version 0.17.0.